**Mounting a repo versus authenticating GitHub MCP (Managed Agents, Ruby)**

GitHub can enter a Claude Managed Agents session (beta) in two ways: as a mounted repository and as an MCP server. Each way has its own place for a secret. For the mount, the token is written inline in the hash that describes the repository, under the key `authorization_token` of the `github_repository` resource. For the MCP server, the credential is not written in the session call at all; it is held in a vault, and Ruby code points the session at that vault by passing `vault_ids: [vault.id]` to `client.beta.sessions.create`.